A freelance reporter is researching a company that does business with the government. Contract records alone will not finish the story. She also wants details on the firm, people connected to the work, official files, related press coverage, and the classification codes used for industries and purchases.

GovTribe's tools for Claude include six that fit this background research. Four search for organizations, people and documents: `Search_Vendors`, `Search_Contacts`, `Search_Government_Files` and `Search_Government_Related_News_Articles`. Two more search category codes: `Search_Naics_Categories` for NAICS (North American Industry Classification System) categories and `Search_Psc_Categories` for PSC (product and service code) categories.

The spelling of the last two matters when she looks for them in the list, since the tool names use `Naics` and `Psc` with only the first letter capitalized. GovTribe appears in the Claude marketplace, where the "Add to Claude" button on its listing adds it.